**Keeping refund prompt edits away from technical replies**

Editing the instructions for refund tickets without affecting answers to technical questions becomes possible when every kind of ticket gets a separate prompt. To arrange this on Claude Platform, the application first asks Claude to label the ticket as a refund, a technical question, or a general question. Its code then makes another request that pairs the ticket with the matching prompt and help articles. Sorting first and replying second in this way is a two-step workflow.